Custom drivers for the browser and computer toolsets (beta, in Anthropic's Python and TypeScript SDKs) are an advanced case. A driver is the component that operates the browser or desktop for Claude, and you can write one with a browser automation library such as Playwright. That route is meant for situations where no provider's driver fits. The recommended first step is a driver from a provider, which brings an agent down to a few lines of code.